**The two arguments of `ToolRunner` in C#**

`ToolRunner`, called as `client.Beta.Messages.ToolRunner`, takes the request first and the tools second. The first argument is a `MessageCreateParams` holding `Model`, `MaxTokens` and `Messages`; the second is a separate collection of `BetaRunnableTool` objects. The result is the Claude C# SDK's tool runner (beta), which executes tools and continues the conversation, and whose messages are consumed with `await foreach`.

```csharp
// getWeatherTool and calculateSumTool are BetaRunnableTool instances.
var runner = client.Beta.Messages.ToolRunner(
    new MessageCreateParams
    {
        Model = Model.ClaudeOpus5_6,
        MaxTokens = 1024,
        Messages =
        [
            new BetaUserMessageParam { Content = "What is 8 + 34?" },
        ],
    },
    [getWeatherTool, calculateSumTool]
);

await foreach (var message in runner)
{
    Console.WriteLine(message);
}
```